**What decides Claude Tag's reach on GitHub**

An admin might notice that Claude Tag cloned a public repository nobody had given the channel access to. That can happen, because git may remain able to clone public repositories outside the grant. Apart from this exception, GitHub access is bounded by the set of repositories granted to the channel, and the credential's allowed websites setting, which scopes other services, is not the control that applies.